**Surely some tag on the session object marks it as coming from the Chrome side panel?**

For remote sessions and chats, none does. The Compliance API (Claude Enterprise) has no field that identifies either one as a Claude in Chrome conversation; a side panel Cowork session in the cloud simply has `product_surface` set to `cowork_remote`. Only local sessions carry `claude_in_chrome`. Covering the browser extension completely means retrieving all `cowork_remote` sessions and all chats, in addition to those local sessions.

Skip deduplication between the two as well. A chat can continue in a remote session, and each side can hold content that the other doesn't, so discarding either one loses part of the conversation.